**Q: Our cap on how many members the Claude organization can have seems different from last quarter. Can the Compliance API show me the old and new numbers?**

Yes. Query `GET /v1/compliance/activities` and look through the `claude_organization_settings_updated` activities for an `updates` entry whose `type` is `members_limit`. That entry records a change to the organization's members limit. Its `current_value` is the setting immediately after the change, and its `previous_value` is the setting immediately before it. Both are numbers, though each is optional and may be null.

A limit raised from 50 to 75 could appear as:

```json
{"type": "members_limit", "current_value": 75, "previous_value": 50}
```